Each month a planning manager at a packaging plant estimates the next month's revenue, and her director asks for a number showing how close those estimates have been.

The variance-analysis skill in Anthropic's finance plugin defines two measures:

```
Forecast Accuracy = 1 - |Actual - Forecast| / |Actual|

MAPE (Mean Absolute Percentage Error) = Average of |Actual - Forecast| / |Actual| across periods
```

The vertical bars mean absolute value, so a miss in either direction counts the same, and the divisor is the actual figure rather than the forecast. If she forecast $900K for January and the actual was $1,000K, the error is 10% and accuracy is 90%. MAPE is the average of those error ratios over all the periods tracked.

The skill recommends tracking accuracy over time to improve planning. Its table has one row per period with Forecast, Actual, Variance and Accuracy columns, and a final average row that reports MAPE.